A solar installer's developer wants GitHub-style tags on the company's site-survey plugin to trigger releases, with the CI job choosing the moment that field crews get each build. Her first attempt stalls because the plugin lives in a marketplace that is synchronized from Git.

The Plugins API, available only to Claude Enterprise organizations (not Claude Console organizations or those with HIPAA readiness enabled), supports this release pipeline: CI uploads every tagged build and determines when one is served to members. Two conditions come first. The plugin must be organization-owned and sit in a `manual` marketplace, because a Git-synchronized marketplace accepts no uploads. The Enterprise Admin API key also needs both `read:plugins` and `write:plugins`. She can list the eligible marketplaces with:

```
GET /v1/organizations/plugin_marketplaces?owner_type=organization&source=manual
```